`ErrorEvent` is the type for an error event in a stream in the Anthropic SDK for Rust. It has no `status()` method. It does have `kind()`, which follows the event's code or type. The `CLAUDE.md` of anthropic-sdk-rust says that this rule takes the place of the shared rule that such an event never gets the class for a status.